*Asked by a Java developer scoping a side project:* "What does Anthropic actually offer for Java? I want Claude to call a few tools that I define, ideally described as plain classes. And I'm assuming the Agent SDK ships alongside it?"

Two of your three items are covered. The Java SDK supports the Claude API, and it supports tool use with annotated classes, meaning tools that you define as Java classes carrying annotations. That annotated-class tool use is in beta.

The assumption about the Agent SDK doesn't hold: an Agent SDK is not yet available for Java. Scope the project around the Claude API and the beta annotated-class tool use, since those are what the Java SDK gives you.